Any competitor price, feature launch date or customer name should be confirmed before a sales team circulates it. This holds for competitive material written by Claude, even though spotting patterns in deal notes and synthesizing information across rivals are strengths of Claude. The checking goes more easily when the prompt tells Claude to add citations and reference links. Verifying those specific facts is a step to take before sharing any Claude-generated battlecard, the reference card that reps keep on a competitor.